**My latency search gave the same setup for both "best at today's cost" and "best within the limit". Did I do something wrong?**

Probably not. A measured latency search on the Claude API picks the fastest eligible configuration twice: among those costing no more per task than the current setup, and among all that meet the quality bar, any second-wait limit and the cost limit per task. One configuration can be both. It always is when the cost limit is no higher than today's cost, because everything eligible then already costs no more than the baseline. Where one configuration fills both slots, state that in the report.